The Entry point / grounding row is the first row of the Tier Design table in the social studies teacher plan of Anthropic's `k12-lesson-differentiation` skill. For the Below tier it lists the 4–6 key vocabulary terms addressed and the status of the sourcing routine, which is either scaffolded via a named annotation frame type or established. For the Above tier it names the forward standard from the state's vertical alignment, by code plus a gist of at most 10 words. The At tier's cell holds "—".